Claude Cowork, where users hand Claude a task to finish, lived on the user's laptop until July 7, 2026, which meant the work stopped whenever the user stepped away. Anthropic explained its move to mobile and web by saying that people keep giving Claude bigger jobs, and that work of that size does not fit in one sitting.